Pairing User OAuth with the bot endpoint `/v2/im/chat/messages`, or pairing Client Credentials with the user endpoints under `/v2/chat/users/...`, crosses the two Zoom Team Chat integration types. Mismatches of this kind, user-type auth on bot-type endpoints or bot-type auth on user-type endpoints, account for most implementation issues, according to the API Selection Guide in the team-chat skill of the partner-built Zoom Plugin for Claude.